A marketing team is about to start using a new video review website, and its manager asks IT a simple question: will her people be able to open it on Monday, or will the company's web rules stop them? The administrator would like to answer before anyone runs into a block.

At this company those web rules are ZIA policies, ZIA being the internet access product in the Zscaler cloud security platform. The Zscaler plugin for Claude includes a slash command for the question:

```
/check-access
```

It checks whether a user or group can access a specific URL via ZIA policies. Since it works for a group as well as for a single user, it fits both the whole marketing team and any one person who later reports trouble with the site.